**`f`, `F`, `t`, `T`, `;` and `,` in Claude Code's vim NORMAL mode**

These motions search for a character on the current line in NORMAL mode of Claude Code's vim editor mode. `f{char}` jumps to the next occurrence of the character, and `F{char}` jumps to the previous one. `t{char}` stops just before the next occurrence, while `T{char}` stops just after the previous occurrence. `;` repeats the last f, F, t or T motion, and `,` repeats it in reverse.